Extension attrs and the bootstrap endpoint both deliver per-user config to the Claude Office add-in, but they differ in what the admin writes and what they hold. Extension attrs are set with `az rest PATCH`, one user at a time. On Anthropic's app they carry only the eight keys listed in the update-user-attrs guide, as flat strings of at most 256 characters. A bootstrap endpoint is an HTTPS service the admin writes, and it can return any JSON, including arrays, nested values and base64.